Deleting the `thinking` field from a request is one valid way to follow a Claude API error that rejects a thinking-off setup and suggests turning thinking on. Writing `{"type": "adaptive"}` as the `thinking` value is the other. Both lead to adaptive thinking, which is what the 400 messages about `"disabled"` and `"between_tools"` mean by the phrase "enable thinking."